**The Project startup line in Claude Code, and its absence**

The startup line in an interactive Claude Code session names the claude.ai Project used for usage reports and where it came from:

```text
This session names claude.ai Project 4b1d7e2a-9c3f-4e8a-b6d1-2f5a7c9e0b13 for usage reports (~/.claude/settings.json)
```

A missing line means that the session can't send a Project or that nothing names one. Check the Claude Code version and the requirements for sending a Project first. Then confirm that a source, such as `attributionProject` or `CLAUDE_CODE_ATTRIBUTION_PROJECT`, holds a value that isn't empty.